**Testing outbound access from an agent pod that lacks curl**

Proving that an agent pod can't reach the open internet requires a connection attempt from inside the pod, and the slim agent image in the Claude Agent SDK Kubernetes hosting cookbook ships without curl. Python fills the gap. First a pod name is fetched:

```bash
kubectl -n claude-agent get pods -l role=agent -o jsonpath='{.items[0].metadata.name}'
```

Next, `kubectl exec` runs `python3 -c` in that pod with `socket.setdefaulttimeout(5)` followed by `socket.create_connection(('example.com',443))`. These two steps make up what the cookbook presents under the heading "Verify the egress lockdown".